At a veterinary supply distributor, Helen is wiring video support calls into a WPF app. The Zoom layer gives her pictures in the older Windows format, and she needs a method that turns each one into something WPF can show.

The Zoom plugin's UI Integration Guide for Zoom Video SDK Windows places that method, `ConvertBitmapToBitmapSource`, in the WPF version of `ZoomSDKInterop.cs`:

```csharp
private BitmapSource ConvertBitmapToBitmapSource(Bitmap bitmap) {
    if (bitmap == null) return null;
    
    using (var memory = new MemoryStream()) {
        bitmap.Save(memory, System.Drawing.Imaging.ImageFormat.Png);
        memory.Position = 0;
        
        var bitmapImage = new BitmapImage();
        bitmapImage.BeginInit();
        bitmapImage.StreamSource = memory;
        bitmapImage.CacheOption = BitmapCacheOption.OnLoad;
        bitmapImage.EndInit();
        bitmapImage.Freeze();  // Make thread-safe for WPF
        
        return bitmapImage;
    }
}
```

A null bitmap returns null. Otherwise the Bitmap is saved as PNG into a `MemoryStream`, `Position` is reset to 0, and the stream is loaded into a `BitmapImage` between `BeginInit()` and `EndInit()` with `BitmapCacheOption.OnLoad`. `Freeze()` comes last, making the frame thread-safe.